**Decision guide: where a skill lives and which settings change what is sent**

These choices apply to Claude for M365, the Claude add-in for Office apps. "Model endpoint" means the service that the deployment is configured to get model responses from.

**Keep a skill on the device, or save it to the account?** An uploaded skill stays in `claude-local-skills` on the device. Like chat history and connector registrations, it is not synced to other devices and has no server backup. Choosing **Save to claude.ai** stores the skill in the user's Claude account and not in `claude-local-skills`. The option is shown only when the add-in connects to claude.ai with a Claude account. Local storage does not keep a skill's contents on the device, since the add-in sends chat history and skill contents to the model endpoint when Claude uses them.

**Leave a skill turned on?** Each enabled skill adds its name and description to every chat request. Its instructions and Markdown files are sent as well when Claude uses the skill. With a Claude account sign-in, requests also list each plugin the user has turned on, by name and description, with the names of its skills and connectors.

**Which organization setting does what?**

| In the organization's Claude settings | Effect |
| - | - |
| Skills turned off (Claude account sign-in) | Both the skill descriptions and the plugin descriptions stop |
| "Code execution and file creation" turned off, or settings unreadable by the add-in | Attached files are not uploaded, and Claude runs no code on Anthropic's servers |

In the second case the add-in reads attachments on the device. What Claude reads from them, and any attached images, still go to the model endpoint.